When staff want to change a price within store guardrails, run a promotion with a scope, depth and dates, mark down stock or capacity that is not selling, get a rate recommendation from demand or sell-through pace, or see the margin preview before staging, the merchant agent in Anthropic's anthropics/commerce-agents repository has a skill for it. A question about why revenue moved does not need that skill, and neither does a request for promotional copy. The skill is named pricing-promotions, and its file is `merchant-agent/skills/pricing-promotions/SKILL.md`.